**Where the option to bring a session into ongoing work appears**

Priya runs a small consultancy and holds accounts on different plans for different clients. A cloud session that began as one bug fix has grown into weeks of follow-ups, and she wants Claude to coordinate them, but the session's menu looks different in each account.

What she wants is Claude Code Projects, in public beta: one ongoing conversation where Claude starts a thread, a separate session, for each task. She opens the session's sidebar menu or its **Move** submenu and looks for **Continue in project** or **Move to project**.

The plan decides what appears. Team and Enterprise plans don't show **Continue in project**. On Team, she uses **Move to project** for a cloud session instead. On Enterprise, she brings the work in herself, for example by describing it in the project conversation.